**`include_archived` on List Federation Rules**

`include_archived` is an optional boolean query parameter of the Claude API's beta List Federation Rules endpoint, `GET /v1/organizations/federation_rules`. Its default is false, so archived federation rules are excluded from the list. Setting it to true adds them:

```bash
curl "https://api.anthropic.com/v1/organizations/federation_rules?include_archived=true" \
    -H 'anthropic-version: 2026-10-21' \
    -H "Authorization: Bearer $ANTHROPIC_API_KEY"
```

The variable in the bearer header must hold an OAuth access token with the `org:admin` scope, not an Admin API key.